**Is there one analytics API for all of Claude, or several?**

*I assumed Anthropic had a single analytics endpoint covering every Claude product. Which docs should I start with?*

There are two product analytics APIs, and the choice depends on which Claude product your organization manages. Organizations that use the Claude Platform want the Claude Code Analytics API. Claude Enterprise organizations want the Claude Enterprise Analytics API.

They also take different credentials. The Claude Code Analytics API uses a Console Admin API key, which an organization admin creates in the Claude Console. The Claude Enterprise Analytics API uses an Analytics API key, which the organization's primary owner creates in claude.ai. Work out which product you manage first, because that tells you which key to request, where it gets created, and who has to create it.